Hana moderates online book-club evenings and has a small Linux bot join each one. She wants it to greet the room, write privately to one member, read what people type, and remove a stray message.

The Chat Helper (`IZoomVideoSDKChatHelper`) in the Zoom Video SDK for Linux covers sending and deleting, as the singleton-hierarchy guide in the partner-built Zoom plugin (anthropics/knowledge-work-plugins) shows. It comes from the SDK object, `video_sdk_obj`:

```cpp
IZoomVideoSDKChatHelper* chat = video_sdk_obj->getChatHelper();
chat->sendChatToAll("Hello everyone!");
chat->sendChatToUser(user, "Private message");
chat->deleteChatMessage(messageID);  // host only
ZoomVideoSDKChatPrivilegeType priv = chat->getChatPrivilege();
```

Deletion carries a condition: `deleteChatMessage(messageID)` is host only, so the bot must be the host to remove anything. `getChatPrivilege()` checks chat privileges. To read incoming messages, Hana implements `onChatNewMessageNotify()` in the delegate, the object that holds her event callbacks.